**Should retrieved passages always be custom content?**

*I've built plenty of RAG systems. Since my retriever's passages are already chunked, I figured custom content is the only sensible format for Claude citations.*

It isn't the only one, and the choice depends on how finely you want Claude to cite. In retrieval-augmented generation (RAG) on the Claude API, you have two options for retrieved chunks.

To let Claude cite specific sentences within a chunk, put each RAG chunk into a plain text document, which the API splits into sentences.

To prevent further chunking, or to customize any additional chunking yourself, put the RAG chunks into one or more custom content documents. The API then uses your content blocks unchanged. Either way, set `citations.enabled=true` on every document.